Picking a managed IAM policy for a model-calling workload on Claude Platform on AWS depends on whether it writes to Claude Managed Agents resources. A service that only sends synchronous or batch inference requests needs nothing broader than `AnthropicInferenceAccess`. That policy cannot create, update, archive, delete, process or rotate anything in Claude Managed Agents. A service that needs inference along with all of those actions gets `AnthropicLimitedAccess`.